Updating, deleting and reading one specific organizational group in the Zoom Workforce Management API all go to a single path, and the HTTP method decides the action. An update uses PATCH and is named `updateOrganizationalGroup`. A deletion uses DELETE and is named `deleteOrganizationalGroup`. A read uses GET and is named `getOrganizationalGroup`. The endpoint inventory of the Zoom plugin in Anthropic's `knowledge-work-plugins` repository gives that shared path, with the group's ID as its parameter, as:

```
/workforce-management/organizational-groups/{organizationalGroupId}
```